A computer science student is building a club website for a final project and wants members to join the weekly Zoom call from inside it. His project already manages its dependencies with npm, and he needs to know which package to add and what to import.

For Client View, the full-page meeting interface of the Zoom Meeting SDK for Web, the package is `@zoom/meetingsdk`. The Client View skill in the partner-built Zoom plugin from the anthropics/knowledge-work-plugins repository gives the install command:

```bash
npm install @zoom/meetingsdk --save
```

He then imports the named export `ZoomMtg`, the global singleton through which Client View is initialized and meetings are joined:

```javascript
import { ZoomMtg } from '@zoom/meetingsdk';
```

The same skill also describes loading the SDK from Zoom's CDN with script tags, as an alternative to npm.